`attribution.commit` and `attribution.pr` are the Claude Code settings keys that control the `Co-Authored-By` commit trailer and the pull request footer. Set them to your own text to replace the defaults, or to empty strings to remove the trailer and footer. In the TypeScript Claude Agent SDK, they are passed through the `settings` option:

```typescript
settings: {
  attribution: { commit: "", pr: "" }
}
```